Year-over-year revenue growth is computed by subtracting the comparison quarter's revenue from the reported quarter's revenue and dividing by the comparison quarter's figure. Gross margin comes from dividing gross profit by revenue. For computed values like these, the earnings preview prints the formula in its appendix, links every input to the reference row where that input is documented, and adds the label "S&P Capital IQ (calculated)". The convention is set in `report-template.md`, part of the earnings-preview-beta skill in S&P Global's plugin.